Domain restrictions for Claude's web fetch tool exist both for an organization and for an individual Messages API request. While web fetch is on, an organization admin can set allowed or blocked domains on the Capabilities page of the Claude Console. In a request, the tool definition takes `allowed_domains`, which limits fetching to the listed domains, or `blocked_domains`, which names domains never to fetch from. The two fields cannot appear together in one definition.

```json
{
  "type": "web_fetch_20250910",
  "name": "web_fetch",
  "allowed_domains": ["example.com", "docs.example.com"]
}
```